A dentist's office manager wants a single total of what three ad campaigns delivered and is ready to add up the column in her spreadsheet.

The ad-manager skill in Anthropic's Small Business plugin flags that as a trap. In ad platform exports, `Results` can mean something different for each campaign: one row's result may be a lead form, while another's is a page view. Adding them would mix unlike things into one number.

The skill has Claude check the `Result type` column first, if the export includes one, to see what each row is counting. When that column does not exist, Claude should say that the results are not comparable across campaigns rather than summing them.